**The Claude Tag version setting: switching from Legacy to New**

**Claude Tag version** is the setting that moves a Slack workspace or channel from Legacy, the earlier Claude in Slack, to Claude Tag. An admin opens **Claude's access > Channels** at `claude.ai/admin-settings/claude-tag?access=channels`, opens the page of the workspace or channel, goes to its **Advanced** tab, and sets **Claude Tag version** to **New**. For a channel that inherits the setting, the change belongs on the **Advanced** tab of its workspace's page instead. A Team plan organization with the single **Respond in channels** switch has no **Claude Tag version** controls and nothing to migrate.